A shift lead is logging a mill that faulted this morning. It has not restarted, so there is no end time, and the plant's code for the fault is a local one. She wonders how those details are handled in the record.

In the downtime record contract of the claude-for-manufacturing plugin (anthropics/claude-plugins-official), passed from `breakdown-diagnosis` to `daily-production-report`, four stoppage fields are marked "Degrades" rather than "Required" or "Optional". `ended_at` may be null, which means still down, not zero duration. `duration_minutes` is null while `ended_at` is null. `reason_code` is the plant's own code and is not remapped to a canonical set, because inconsistent codes are a finding the report itself raises. `shift` is resolved against the site's shift pattern and day boundary. The contract's example of an ongoing stoppage has:

```yaml
ended_at: null
duration_minutes: null
reason_code: MECH-04
shift: "1"
```